**Did Doppel cut false positives by letting more phishing through? That's usually the trade.**

Not according to Anthropic's case study on Doppel. With Claude, Doppel reduced the number of legitimate emails flagged as malicious by about 68%, and the study reports no dip in malicious recall, meaning the share of truly malicious emails caught did not fall. Overall accuracy also went up: as of December 2026, Doppel's accuracy on its sealed holdout set had risen from about 90% to 97%. The sealed holdout is a set of examples that models are never tuned against, and a detection change that fits only the examples it was shown appears there as a regression.